`effort` became a field of a Claude Managed Agents agent's model configuration on July 22, 2026. It sets the effort level for the agent's model. The field is nested: it belongs inside the `model` object of the request that creates the agent. A developer defining a new agent could, from that date, choose the effort level as part of the agent's own definition.